While adding monitoring to a Rust command-line tool that explains build logs with Claude, a developer is about to add the tracing crates without choosing a version. A reviewer stops the change and asks which version they will resolve to.

The question matters for OpenTelemetry tracing with the Anthropic Rust SDK. The version of the OpenTelemetry crates has to match the version in the name of the SDK's Cargo feature. The feature `opentelemetry-0_33` carries 0.33 in its name, so the crates must be at 0.33:

```bash
cargo add anthropic --features opentelemetry-0_33
cargo add opentelemetry@0.33 opentelemetry_sdk@0.33 opentelemetry-stdout@0.33
```

The `@0.33` suffix selects the matching version for each crate. The second command is for applications that don't use the OpenTelemetry SDK yet, and it includes a console exporter for printing spans, the records that the SDK emits for its requests.